**Lab exercise: deciding in Python whether stage two may start**

*Setup.* A Claude Managed Agents (beta) session has received a `user.define_outcome` event asking for a cleaned dataset. An outcome is a task that a separate grader scores against a rubric, iteration by iteration. A second outcome, a written summary of the dataset, is waiting.

*Step 1: read the verdicts.* Retrieve the session and loop over its evaluations.

```python
TERMINAL = {"satisfied", "max_iterations_reached", "failed", "interrupted"}

session = client.beta.sessions.retrieve(session.id)
for ev in session.outcome_evaluations:
    print(ev.outcome_id, ev.result, ev.result in TERMINAL)
```

Each entry has an `outcome_id`, which looks like `outc_01a...`, and a `result` such as `satisfied`.

*Step 2: apply the chaining rule.* Only one outcome runs in a session at a time. The summary's `user.define_outcome` goes out only after the dataset outcome's terminal `span.outcome_evaluation_end`. The four values in `TERMINAL` are the complete list of results that permit it. `needs_revision` is missing on purpose, since it means that another iteration follows.

*Step 3: judge whether to continue.* All four terminal results allow chaining, but they mean different things. `failed` signals that the rubric fundamentally doesn't match the task, and `max_iterations_reached` signals that grading cycles ran out. Decide which ones your pipeline accepts.

*Step 4: inspect the dataset.* Wait for the session to be idle, then fetch the deliverable through the Files API with `scope_id=session.id`. The `files.list` call needs the `managed-agents-2026-04-01` header for `scope_id`. This retrieves what the agent wrote to `/mnt/session/outputs/`, a directory that self-hosted sandboxes lack.

*Check yourself.* Why wait for idle after `max_iterations_reached`? The agent may still run one final revision.